**How SDKs spell `default_config.enabled`**

`default_config.enabled` belongs to the agent toolset in Claude Managed Agents (beta), and its recommended value is `false`. With tools off to begin with, you enable just the ones the agent needs. The spelling depends on the SDK language:

- Java and PHP: `defaultConfig.enabled`
- C# and Go: `DefaultConfig.Enabled`

Anthropic lists this setting as the way to give an agent the smallest tool set.